**Network access for Claude Code cloud scheduled tasks**

*Q: Scheduled runs in the cloud. Separate network rules or not?*

Not separate. Claude Code cloud scheduled tasks use the same cloud environments as other cloud sessions, with the same network access levels. A cloud environment is the configuration that sets a session's network access, environment variables, network secrets and setup script, so there is no second set of rules to learn for scheduled work.

For example, a scheduled run in the **Default** environment gets **Limited** network access, which reaches package registries and other allowlisted domains, just as a session you started by hand there would. Cloud sessions are available on Pro, Max, Ultra and Team plans, and for Enterprise users whose seat includes Claude Code.